**Deleted branch or bad characters: two different outcomes**

A CI job validates the branch `release/v2+hotfix` after someone has deleted it. The call succeeds, the report says `valid: false`, and `manifest_error` explains that the branch was not found. Had the job sent `release v2`, `main..dev`, an empty string, or a name longer than 255 characters, the answer would have been `400`. Only ASCII letters, digits, `.`, `_`, `-`, `+`, and `/` are allowed in the `ref` field of `validate_repository`, the marketplace check in the Claude Enterprise Plugins API. In the Python SDK:

```python
client = anthropic.Anthropic()

report = client.organization.plugin_marketplaces.validate_repository(
    repository_url="https://github.com/example-org/claude-plugins",
    ref="release/v2+hotfix",
)
print(report.valid)
```